**Q: My list for our Claude Desktop rollout: add an MCP server for everyone, cap token use, and put up a banner. Where is each one in the Enterprise Admin Console?**

They sit on three pages under **Organization settings > Desktop 3P**.

- **Connectors** covers managed MCP servers, built-in connectors, users' own MCP servers, and desktop extensions. Your shared server goes here.
- **Limits** covers a per-user token limit and its window, plus automatic deletion of idle sessions. The cap applies per user.
- **Appearance** covers the banner, end-user attribution, feature announcements, and deprecation warnings.

Save the **Connection** page first, since these pages can be saved only once a connection has been saved.